**Waiting longer on a gateway that only sends pings**

A platform engineer runs the gateway behind his company's third-party (3P) deployment of Claude Desktop. While the upstream model is silent, the gateway sends keep-alive pings on the streaming response. On long requests, users' sessions stop waiting before any model output arrives.

The setting that fits is `inferenceStreamIdleTimeoutSec`, added for 3P deployments in Claude Desktop v1.44121.1 (2026-09-02). It sets how many extra seconds Chat, Cowork, and Code sessions wait for model output on a streaming response that is sending only keep-alive pings. The range is 300 to 1800 and the default is 300. He raises it to 900, which gives the silent model 15 extra minutes in place of 5.

The key applies to the gateway provider only.